Base64-encoded data is the only way to send Claude a PDF on three platforms: Amazon Bedrock, its bedrock-runtime variant, and Claude Models on Google Cloud (Google managed). URL and `file_id` sources do not work there, although the feature itself is stable. No such limit is noted for the Claude API, for Claude Platform on AWS, or for the Anthropic managed form of Claude Models on Google Cloud, where PDF support is likewise stable.